**Q: My platform defaults to UTF-16 strings. Is it fine to put MCP messages on the wire that way as long as the JSON is valid?**

It isn't. The Model Context Protocol (MCP) encodes its messages with JSON-RPC, and revision 2026-07-28 of the specification says those JSON-RPC messages MUST be UTF-8 encoded. Valid JSON in another character encoding doesn't meet that requirement. The rule is stated for MCP messages in general, not for one transport, so it applies on stdio and on Streamable HTTP alike. Convert your strings to UTF-8 bytes before sending them, and decode what you receive as UTF-8.